**Q: Will the Claude SDK's fallback middleware also switch models when my first call errors out? I assumed it was a general failover tool.**

It isn't general failover. The client-side refusal fallback middleware, a beta feature of the Claude SDKs, has a single trigger: a Create a Message response whose `stop_reason` is `"refusal"`. When that happens, it retries the request using the entries of the fallback list you configured, taking them in order. The category of the refusal makes no difference, since every category is retried. Nothing else starts a retry. If your first request fails with an error, that error reaches your code the same way it would with no middleware installed, so keep your existing error handling for that case.